No second model steps in on its own when Claude Fable 5.2 (`claude-fable-5-2`) refuses a request: the request ends there, since refusal fallbacks are opt-in. Go code for this model should opt in by default, and where it runs determines the mechanism. On the Claude API or Claude Models on Google Cloud (Anthropic managed), the only platforms where server-side fallback is documented, the beta request carries the `Fallbacks` parameter. Anywhere else, the application registers the Claude Go SDK's client-side middleware, `betafallback.BetaRefusalFallbackMiddleware`.